Someone writing a Claude API prompt that classifies app reviews may be unsure whether the samples match real reviews or vary enough. That person can hand the samples to Claude and request an assessment of how relevant and how diverse they are. If the set is thin, Claude can be asked to write more samples modeled on the originals. Both requests work with current Claude models, Claude Haiku 4.5 and Claude 4.6 and later included, and both support few-shot prompting, the practice of guiding output with examples.